**The easy edit gets about half the gain**

To shorten its nightly code-repair jobs, a ticketing platform pasted Anthropic's slow-command text (run independent parts of slow commands in parallel, keep every test) into the system prompt of its Claude Opus 5.6 agent. Jobs became only somewhat quicker.

Placement explains the modest result. In Anthropic's testing, that text in the system prompt reduced average time by about 8 percent. Delivered as a reminder, in a system message inside the conversation, it cut average time by about 15 percent with similar quality, while slightly raising cost.

To get the larger effect, the application times each command and sends the system message when one runs longer than 15 seconds. It sends at most one per minute and leaves each in the conversation history. The team should budget for the small cost increase.